**Q:** As I remember it, the math-olympiad skill lets even a lemma with a one-line proof stay separate if stating it makes the structure clearer. True?

**A:** True. The lemma granularity rule in the Presentation Pass Prompt, which the math-olympiad plugin (Anthropic's claude-plugins-official repository) uses to polish verified proofs, keeps a lemma standalone in two cases: it is used twice, or its statement alone clarifies the structure, even with a 1-line proof. The rule in the other direction is to inline a lemma, folding it into the main argument, if it is used once and its proof is at most 3 lines. Lemmas that stay standalone should get descriptive names, such as "Combinatorial dimension bound" rather than "Lemma 2".